**Q: Why doesn't Claude Code remember that I trusted my home directory? I accepted the prompt there yesterday.**

Claude Code doesn't save the trust when you accept the workspace trust dialog in your home directory itself, so yesterday's acceptance wasn't stored. This is expected and doesn't point to a broken configuration.

The home directory is an exception to the normal behavior. Elsewhere, Claude Code stores the trust you accept according to where you start it: on the git repository root when you're in a repository, or on the starting directory when you're outside one. Starting Claude Code from your project's folder lets the trust be saved for that project.